# Two ways to locate the code that breaks thinking blocks

Somewhere in your project, code alters content that precedes a thinking block, and Claude's preserved thinking rejects the block as "bound to a different conversation". The error can name what changed, but you still have to find where it happens. One route is a manual search. The other uses Claude Code: run `claude update`, open Claude Code in the repository that holds the integration, and enter `/claude-api preserved-thinking-migration`.